Before generating his first draft, a medical writer wants to know where the layout of the trial document will come from and whether he must point the tool at a particular file. In the clinical-trial-protocol-skill from Anthropic's anthropics/life-sciences repository, which generates clinical trial protocols for devices or drugs, the answer lies in the `assets/` directory. The skill treats any `.md` file in that directory as a clinical protocol template, meaning a reference for protocol structure and content guidance. Available templates are detected automatically and used dynamically, so the rule is based on location and file extension rather than on one fixed file name. To see what will guide the structure of his protocol, the writer looks at the Markdown files in `assets/`.